Claude's automatic summarization, which applies on paid plans with code execution enabled, condenses earlier messages when a long conversation approaches its context limits. It does not discard the chat history. The full history is preserved, so Claude can still reference what was said earlier in the conversation even after the summarization has taken place.